**One entry for web page actions, and no name**

Kwame tests a hotel booking site and wants Claude to click, hover and read pages. His request builder insists on a name for every tool, and he has begun drafting a separate entry for each action.

The browser toolset in the beta Claude Messages API (`POST /v1/messages`) replaces that list. It is a single `tools[]` entry with `type: "browser_toolset_20260801"`, and it declares the whole browser tool family. Bash entries need `name: "bash"` and code execution entries need `name: "code_execution"`, but this one carries no `name` at all. Its optional fields include `cache_control` and `configs`, the latter holding overrides for individual members of the family. In JSON, it sits next to a bash entry like this:

```json
"tools": [
  {"type": "bash_20250124", "name": "bash"},
  {"type": "browser_toolset_20260801"}
]
```

Kwame relaxes his builder's name check for this type.